**Writing model prices in a Claude Desktop JSON configuration**

To give per-model rates through a local file or bootstrap remote configuration rather than MDM, Claude Desktop v1.37937.0 (2026-08-25) expected one object per model. The model was identified by a string in `name`, and its rates were the numbers `inputPerMtok`, `outputPerMtok`, `cacheReadPerMtok` and `cacheWritePerMtok`. Those objects were listed in a `models` array next to the boolean `enabled` and the number `multiplier`, and the whole group sat inside `pricing` under the top-level `models` object.

```json
{"models": {"pricing": {
  "enabled": "<boolean>",
  "multiplier": "<number>",
  "models": [{
    "name": "<string>",
    "inputPerMtok": "<number>",
    "outputPerMtok": "<number>",
    "cacheReadPerMtok": "<number>",
    "cacheWritePerMtok": "<number>"
  }]
}}}
```